A logistics company has Claude in its Slack workspace, and the dispatch team keeps pasting the same routing checklist into the channel before every request. They want Claude to arrive in that channel already equipped with the team's workflow.

A Claude Tag Bundle fits this need. A Bundle gives Claude tools in the Slack channels and workspaces that it is attached to. It can also load plugins into Claude's sessions, and those plugins bring components such as skills, hooks, and MCP servers. The developer can add a plugin that carries the dispatch workflow to a Bundle attached to the dispatch channel, so that Claude has that workflow in Slack.

The Bundle's plugin list can be managed from the company's own systems through the Claude Tag API, which is in beta and open only to Claude Enterprise organizations.